The `resource` field decides the reach of a statement in `access_policies`, the Claude Office add-in's array of allow/deny rules. A statement without it applies everywhere, exactly as a `disabled_features` entry would. A statement with it applies only to matching documents, identified by Purview sensitivity label or, for the open document, by file path. This policy denies `addin.access`, blocking the add-in on documents carrying a given label:

```bash
access_policies='[{"effect":"deny","action":"addin.access","resource":{"type":"open_file","identifiers":[{"type":"mip_label_guid","equals":"<guid>"}]}}]'
```